Halfway down a list of member invites for a cooking-school scheduling bot, every request starts coming back with status 401. The developer changed nothing. His `org:admin` token, the credential for managing his Claude Console organization, sits in `ANTHROPIC_AUTH_TOKEN`. It is short-lived, and no process renews it in that variable.

The first remedy is to repeat the export, which obtains a new token if the previous one expired:

```bash
export ANTHROPIC_AUTH_TOKEN=$(ant auth print-credentials \
  --profile admin --access-token)
```

Should the 401s persist, he signs in again with the very `ant auth login` command he used originally, then runs the export once more. For him that was:

```bash
ant auth login --profile admin --admin
```

Someone who had signed in with `--scope "org:admin"` instead of `--admin` would repeat that version.